**Requesting usage credits after a Claude Code session or weekly limit**

A subscriber whose session or weekly usage window has run out in Claude Code has an option while the reset time shown in the message is still ahead: managing or requesting usage credits. This matters because the window is seat-based and covers every model, which rules out changing models as a fix. To manage or request the credits, the developer runs this command:

```text
/usage-credits
```